Priya, a product manager, keeps asking Claude for release summaries in a direct message (DM) and then pastes the results into her team's channel. When she is out sick, nobody can pick up the thread, and her teammates repeat fixes she already made.

With Claude Tag, the better place for this request is a public channel. A public channel is where to ask Claude when you want it to use your team's tools on work that others can see, correct, and continue. Priya tags `@Claude` in the team channel and asks for the summary there, so a colleague can carry the work forward in the same thread.

What Claude learns in a public channel helps everyone in that channel. When a request would fit in more than one place, the public channel is the one to choose.